Reordering an item in a row, column, or grid in Claude Design, and nudging a freely placed layer, use the same shortcut from inside the artboard: hold Option on Mac or Alt on Windows and press an arrow key. In a row, column, or grid, the layer trades places with its neighbor, going later with Down or Right and earlier with Up or Left. When the layer is freely placed, it travels a single pixel, and adding Shift makes that 10. Without Option or Alt, arrows only step between layers.